**Q: I tried to swap an Anthropic server tool for my own custom implementation mid-chat, keeping the name so my prompts still match. Claude's API returned a 400. Why?**

Check `error.details.error_code`; for this situation it is `tool_name_conflict`. On the Messages API with the `inline-tools-2026-09-15` beta header, a `tool_definition` in a system message's `tool_addition` block can replace an earlier definition under the same name, but not when that name belongs to a different type of tool. Your custom tool took the name of a server tool, so the request was rejected. Give your implementation its own name, and withdraw the server tool with a `tool_removal` block if the model should no longer have it.

Version upgrades are unaffected: a newer version of the same tool doesn't count as a different type. These tool changes run on models that support mid-conversation system messages, like `claude-opus-5-6`.